**I'm new to Managed Agents on Bedrock. What is `execution_identity` on `anthropic_beta_bedrock_agent` for, and can I skip it for now?**

You can't skip it. In the Anthropic Terraform provider's `anthropic_beta_bedrock_agent` resource, `execution_identity` names an IAM role in your own account. A session of the agent can take that role when the request that creates the session names no role. In Terraform you write it as a nested `aws_role` object holding the role's ARN:

```terraform
execution_identity = {
  aws_role = { role_arn = "arn:aws:iam::111122223333:role/ExampleAgentRole" }
}
```

The argument is required. If a create-agent request names no role, or sends an empty one, Amazon Bedrock refuses it with a 400 error, so a blank placeholder won't get the agent created either.